A customer's key or bucket in Enterprise Frontier Safeguards (EFS) limits how far a failure spreads. When either one fails, usually only that customer is affected. The platform's own key or bucket behaves differently: the platform is the business serving customers with Claude, and a failure of its key or bucket reaches every customer whose traffic uses them.